**Using values with colons, spaces or regex syntax safely**

Settings for a Claude Code plugin can hold text like this:

```yaml
message: "Error: Something went wrong!"
path: "/path/with spaces/file.txt"
regex: "^[a-zA-Z0-9_]+$"
```

Once such a value has been parsed into a bash variable, the variable should be wrapped in double quotes every time it is used, as in `echo "Message: $MESSAGE"`. That instruction to always quote variables is the safe-parsing advice given for special characters in plugin-dev's plugin-settings parsing guide, which covers `.claude/plugin-name.local.md` files.